**Decision guide: matching an advertising task to the Adspirer plugin**

This guide sorts common requests by what the Adspirer Ads Agent plugin for Claude is listed as supporting on LinkedIn Ads, Meta Ads and TikTok Ads.

**The goal is to reach a job role in a given industry.** Ask for a LinkedIn campaign in conversation. The plugin's LinkedIn Ads tools handle sponsored content and audience targeting, and Adspirer's listing gives this example prompt: "Set up a LinkedIn sponsored content campaign targeting CFOs in the finance industry."

**The campaign needs a lead generation form.** Lead generation forms are part of the plugin's LinkedIn Ads coverage.

**The creative is an image or a carousel.** Those formats are supported for Meta Ads, where the plugin also offers audience management.

**The ad is meant for TikTok.** The plugin covers in-feed campaigns on TikTok Ads, and it covers asset validation there too.

**A campaign has to be created.** Describe it conversationally. The listing's example prompts state the platform and campaign type and then the specifics, such as a job role and industry for LinkedIn sponsored content, or a product, target location and daily budget for Google Performance Max.

**The question is how existing campaigns are doing.** Run the `/campaign-performance` command, which works for any connected platform and returns performance metrics with strategic recommendations. The listed example uses Google Ads:

```
/campaign-performance google_ads last 30 days
```